A voice product built on the Claude API needs replies without ellipses, because its text-to-speech engine cannot pronounce them. The developer could write only "NEVER use ellipses", but saying that the reply will be read aloud by an engine unable to voice them works better. The reason reveals the goal, and current Claude models such as Claude Haiku 4.5 and Claude 4.6 and later can generalize from it to produce more targeted responses. This prompting principle is adding context, or motivation, to instructions.